**Finding the session name, session ID and host status after joining a Zoom Video SDK session**

Once a Linux bot has joined, it can report which session it is in and whether it is the host. In the Zoom plugin's Video SDK example, `session->getSessionName()` and `session->getSessionID()` identify the session, while `getUserName()` and `isHost()` describe the local user returned by `session->getMyself()`. The `session` pointer is an `IZoomVideoSDKSession*` from `video_sdk_obj->getSessionInfo()` (the SDK object), and it is null-checked before use. All of this runs in `BotDelegate::onSessionJoin()`.

```cpp
IZoomVideoSDKSession* session = video_sdk_obj->getSessionInfo();
if (session) {
    IZoomVideoSDKUser* myself = session->getMyself();
    if (myself) {
        printf("  Is Host: %s\n", myself->isHost() ? "Yes" : "No");
    }
}
```